**The API surface of the Zoom Probe SDK, as the Zoom plugin for Claude maps it**

The Zoom plugin is a partner-built Claude plugin for planning, building and debugging Zoom integrations, kept in the GitHub repository anthropics/knowledge-work-plugins. Its probe-sdk skill includes a reference map, `probe-reference-map.md`, that sorts the identifiers of the Zoom Probe SDK into classes, methods, and enums or constants.

Two names appear as core classes: `Prober` and `Reporter`.

Eleven core methods follow. The map draws them from the SDK's global and class reference surfaces and presents them as one flat list, without assigning each to a class. They are easier to remember when grouped by their opening word:

- Two start with "request": `requestMediaDevicePermission` and `requestMediaDevices`.
- Two start with "diagnose": `diagnoseAudio` and `diagnoseVideo`.
- One starts with "start" and two with "stop": `startToDiagnose`, `stopToDiagnose` and `stopToDiagnoseVideo`.
- Two start with "report": `reportBasicInfo` and `reportFeatures`.
- The remaining two are `releaseMediaStream` and `cleanup`.

Seven key enums and constants complete the picture, all written in upper case with underscores. Two end in `_TYPE`, namely `RENDERER_TYPE` and `PROTOCOL_TYPE`. A second pair ends in `_QUALITY_LEVEL`: `NETWORK_QUALITY_LEVEL` and `BANDWIDTH_QUALITY_LEVEL`. `SUPPORTED_FEATURE_INDEX` and `BASIC_INFO_ATTR_INDEX` share the `_INDEX` ending, and `ERR_CODE` stands alone.

In total the map records twenty identifiers for the Zoom Probe SDK: two classes, eleven methods and seven enums or constants.